**Could someone give me a copy-paste terminal command to list my tunnels on the Claude API? I have my key in an environment variable but I'm not sure where it goes.**

With your key in `ANTHROPIC_API_KEY`, this curl command calls List Tunnels (`GET /v1/tunnels`):

```bash
curl https://api.anthropic.com/v1/tunnels \
    -H 'anthropic-version: 2026-10-21' \
    -H 'anthropic-beta: mcp-tunnels-2026-06-22' \
    -H "Authorization: Bearer $ANTHROPIC_API_KEY"
```

The key goes in the `Authorization` header as a Bearer token. That line uses double quotes so the shell expands the variable. The `anthropic-beta: mcp-tunnels-2026-06-22` header is required since the Tunnels API is in research preview, and the API may change without a deprecation period. With no query parameters, you get up to 20 non-archived tunnels, newest first.